**Q: Our tool-using agent on the Claude Messages API costs more than we planned. Where do I start cutting?**

There are three steps for spending less on an agent that uses tools:

1. Measure the input tokens in each request. Input tokens are what you send to Claude, and measuring them shows how large each request is.
2. Cache your tool definitions, which are the specifications of the tools that you make available to Claude.
3. Use programmatic tool calling.

All three target cost specifically. If your agent also has a different problem, such as wrong tool calls or long waits, that calls for its own fix: better tool descriptions, an eval and strict tool use for the first, and parallel independent calls and streaming for the second.